A C# developer at a golf course wants its tee-time app to let Claude check the weather. He needs somewhere to describe the function's inputs and somewhere to put the code that answers.

The Anthropic C# SDK's tool runner (beta), which executes tools for Claude, keeps both in a `BetaRunnableTool`. `Definition` carries the JSON schema, and `Run` is the delegate that executes when Claude calls the tool.

```csharp
var getWeatherTool = new BetaRunnableTool
{
    Name = "get_weather",
    Definition = new BetaTool
    {
        Name = "get_weather",
        Description = "Get the current weather in a given location.",
        InputSchema = new InputSchema
        {
            Properties = new Dictionary<string, JsonElement>
            {
                ["location"] = JsonSerializer.SerializeToElement(new { type = "string" }),
            },
            Required = ["location"],
        },
    },
    Run = (toolUse, _) =>
    {
        var location = toolUse.Input["location"].GetString();
        return Task.FromResult<BetaToolResultBlockParamContent>(
            $"Weather in {location}: 20°C, sunny"
        );
    },
};
```

The delegate reads Claude's argument from `toolUse.Input`.